Four workspaces power a language school's homework helper, and all of them write to one Google Cloud bucket that the school wants to stop using. The developer is looking for where to begin in the Claude Console.

This setup is customer-owned storage, which keeps a workspace's Sealed Safety Data in your own bucket under Enterprise Frontier Safeguards (EFS, in beta). Once each workspace's open Safety Cases are answered and closed, the first step is to take every workspace off the bucket, one at a time:

1. Open the workspace's **Data retention** page at https://platform.claude.com/data-controls/retention.
2. Under **Sealed Safety Data storage**, select another bucket after talking to the Anthropic account team. Alternatively, select the **Anthropic managed** card or, if listed, the **Legacy ZDR** card.
3. If **Safety Case and Transcript storage** still shows the old bucket, change it too.
4. Save, then repeat for the other three workspaces.